Fixing a vulnerability while it is still easy to resolve is the reason Claude Code keeps detection and repair together in the development workflow. A developer who has just been shown a security issue can ask Claude to implement the fix directly. The findings come from running `/security-review`, the on-demand security check in a Claude Code session, and the request for fixes follows after the vulnerabilities have been identified.